**Q: My laptop's Claude Code session messaged my cloud session twenty minutes ago and I've heard nothing back. Did the message fail?**

Silence doesn't mean failure here. A Claude Code cloud session, including one running on a self-hosted runner, does receive a cross-session message from another machine, but it can't use the `SendMessage` tool to answer. That holds even when the message carries a reply address, the detail that normally lets the receiving Claude respond to the sender. Waiting in your laptop's terminal won't produce an answer. To see how the cloud session responded, open its transcript at claude.ai/code and read the response there.